`openshell rule get` with `--status pending` lists the rules that NVIDIA OpenShell drafted from blocked connections in a sandbox.

```sh
openshell rule get "$sandbox" --status pending
```

No drafted rule takes effect until a person approves it. The `openshell-sandbox` setup skill, part of the Claude Managed Agents quickstart in anthropics/claude-quickstarts, says to read the list as a summary of what was blocked. It also says not to approve a drafted rule to make the demo pass, and to leave the approval mode of the gateway (the local service that creates sandboxes) on manual.